**What extensionsInfo does not control in the MCP Inspector**

An `extensionsInfo` entry on a Server Card's remote has no power to switch an MCP Inspector feature on or to hide one. A Server Card is a static, advisory JSON document describing a remote MCP server, and the web client has displayed its entries under **Extensions info** since Inspector 2.21.0. Whether the server supports a given extension is settled by the capabilities that it negotiates on the connection. This holds for every entry, whether its badge reads **Trusted** or **Untrusted**.